**Q: I assumed the main payoff of Claude at World Wide Technology was cheaper quoting. Is that what its leaders single out?**

Greg Schloemann, VP in World Wide Technology's AI Transformation Office, picked something else as the biggest win. For him, it has been getting from idea to prototype to production much faster than WWT otherwise would. In Anthropic's case study on WWT, that path has business teams prototyping tools in Claude, after which engineers harden the ones that prove themselves into enterprise applications. Quote automation is one product of that path: in an early pilot, routine quotes were ready for review in about 5 minutes instead of 20 to 30.